**Worked example: measuring Claude Code in a company with two Claude organizations**

Priya's company has a Claude Console organization on the Claude API and a separate Claude Enterprise organization. She wants Claude Code figures from each.

The Console side comes first. The Claude Code Analytics API is free for such organizations, provided they have access to the Admin API, which hers does. With a Console Admin API key in the `x-api-key` header, she runs this cURL request:

```bash
curl "https://api.anthropic.com/v1/organizations/usage_report/claude_code?starting_at=2025-09-08" \
  -H "anthropic-version: 2026-10-21" \
  -H "x-api-key: $ANTHROPIC_ADMIN_KEY"
```

For the Enterprise side she needs the Claude Enterprise Analytics API and an Analytics API key. She cannot make that key herself, because turning on the API and creating its keys is reserved for the primary owner. The owner opens API settings in claude.ai (API under Organization settings) and enables the Analytics API toggle. In the Keys section he chooses Create key, names it, selects the `read:analytics` scope, and clicks Create, then saves the displayed secret in the company's secrets manager.

User activity data from that API gives Priya each person's daily Claude Code sessions, commits, pull requests, lines of code, and tool actions. It also reports chat use (conversations, messages, projects, files, artifacts), Chat and Cowork unified activity (chat activity and Cowork sessions), and other Claude products.

To put the individual figures in context, she adds activity summaries: daily, weekly, and monthly active users for the organization, seat counts, and pending invites. Adoption breakdowns for skills, connectors, classic projects, and the new projects experience complete her report.